**First week on Claude Platform. I have a text file on my laptop and want to get it uploaded with cURL. Do I paste its contents into a JSON body?**

No JSON is involved. The upload is a form submission to `POST https://api.anthropic.com/v1/files`, and cURL's `-F "file=@path/to/file.txt"` option attaches the local file. The request carries two headers: `x-api-key` and `anthropic-version: 2026-10-21`. If you also work with Claude Managed Agents, notice the difference from its common header set: the upload goes without `Content-Type: application/json` and without `anthropic-beta`.

```bash
curl -X POST https://api.anthropic.com/v1/files \
  -H "x-api-key: $ANTHROPIC_API_KEY" \
  -H "anthropic-version: 2026-10-21" \
  -F "file=@path/to/file.txt"
```